A company serving Claude to its customers can have some who qualify for zero data retention (ZDR) and some who don't. Requests from the qualifying customers get ZDR, while requests from the others stay under standard data retention. To keep these treatments apart on the models covered by its ZDR terms, the company divides its end-customer requests into two groups. It might, for example, send eligible end customers' traffic to one workspace and ineligible end customers' traffic to another.